**Q: Can I point the write grant at an Entra group so I'm not maintaining it person by person?**

No. When you limit write actions on the remote Microsoft 365 connector for Claude Desktop on 3P to specific users, each grant in Microsoft Entra covers exactly one user and can't target a group.

Use a script to change who has write actions. It should create a grant on the connector app, **M365 MCP Server for Claude**, when a user gains write actions, and delete that grant with Microsoft Graph or PowerShell when the user loses them. The Entra admin center can't revoke grants made to individual users, so deletion has to go through one of those two tools.